`PROXY_IMAGE` is used by more than the proxy in a Docker Compose install of a Claude Enterprise MCP tunnel, because the daily renewal runs that image too. For this reason it and `TUNNEL_CLIENT_IMAGE`, both set in `.env`, take only digests that were verified or self-built. An upgrade sets each variable to the new digest. The exception is an image just rebuilt on the new release with a forward proxy's CA (certificate authority) and pinned, which stays as it is.